**My agent needs a custom tool. Which flag turns that on in the `ant` CLI worker for self-hosted Claude Managed Agents?**

No flag does, because the `ant` CLI worker doesn't support custom tools. Move to an SDK worker in Python, TypeScript or Go. In the Managed Agents beta, these four capabilities compare as follows:

| Capability | `ant` CLI | SDK (Python, TypeScript, Go) |
| --- | --- | --- |
| Always-on polling | Yes | Yes |
| Sandbox per session | Yes | Yes |
| Webhook-triggered | No | Yes |
| Custom tools | No | Yes |

So the CLI can poll continuously and can launch a fresh sandbox for each session. Starting from a webhook and serving custom tools both call for an SDK worker.